**Who holds the pen: turn-taking with the text editor tool**

A session with Claude's text editor tool, `str_replace_based_edit_tool`, alternates between two parties over the Claude Messages API. One is the model, for instance claude-opus-5-6. The other is the developer's application. The tool is client-side, which means the model only describes an operation as a command (`view`, `str_replace`, `create` or `insert`) and never reaches the file system. The application receives the command and executes it in the developer's own environment.

The six steps of a session split evenly between the two parties:

| Step | Actor | Action |
|---|---|---|
| 1 | Application | Sends the tool along with a user prompt |
| 2 | Claude | Issues a `view` command |
| 3 | Application | Runs the command and returns the results |
| 4 | Claude | Requests a modification |
| 5 | Application | Makes the edit and returns the results |
| 6 | Claude | Gives its analysis and explanation |

Step 3 has a fixed form. The `view` command arrives in a `tool_use` content block, and the application answers by extending the same conversation with a new message. That message has the role `user`, even though a program produced it, and it carries the output in a `tool_result` content block.

Steps 4 and 5 may not happen. In the closing step, claude-opus-5-6 or any other supported model gives a complete account of what it found and which changes it made, and that account can follow an examination alone. An application should therefore accept a final explanation that arrives with no edit before it.